Players of a tabletop wargame ask a rules bot dozens of questions during a match, and the bot's developer attaches the whole rulebook PDF to every call to Claude. The Files API on Claude Platform removes that repetition. The rulebook goes to Anthropic's secure storage one time, the upload returns a unique `file_id`, and each later Messages request points to that ID in place of the file's content. With the Python SDK client, a question then looks like this:

```python
response = client.messages.create(
    model="claude-opus-5-6",
    max_tokens=1024,
    messages=[
        {
            "role": "user",
            "content": [
                {"type": "text", "text": "Can cavalry charge through forest tiles?"},
                {
                    "type": "document",
                    "source": {"type": "file", "file_id": file_id},
                },
            ],
        }
    ],
)
```

This create-once, use-many-times approach means the server stores only the ID and reuses it for every match. The file stays available until it is deleted or reaches its configured expiration.